# Decision guide: which Claude Haiku 5.5 migration work applies to your code?

Use these questions to scope a move of Messages API code to Claude Haiku 5.5.

**Does the code call Claude Haiku 3.5 or Claude Haiku 3?** Both models have been retired on the Claude API, Amazon Bedrock, and Claude Models on Google Cloud (Google managed). Your list is the complete set of Claude Haiku 4.5 migration changes followed by six more areas: model ID, code execution version, text editor version, stop reasons, trailing newlines, and prompts. The questions below cover four of those areas.

**Does it use the code execution tool?** Look at the version string. `code_execution_20250825` and newer versions are accepted by Claude Haiku 5.5. The Python-only `code_execution_20250522` has to be replaced with one of them.

**Does it use the text editor tool?** Move to `text_editor_20250728`. The tool is named `str_replace_based_edit_tool`, and `undo_edit` is not among its commands.

**How does it treat stop reasons?** A stop reason tells the caller why a response ended. When coming from Claude Haiku 3.5 or Claude Haiku 3, add handling for `refusal` and for `model_context_window_exceeded`.

**Were the prompts written for the old model?** Review them. Claude Haiku 5.5, like other Claude 4 and later models, writes in a more concise and direct style and needs explicit direction. If you want a particular level of detail or a particular action, the prompt should say so.